**Acting on what a smart report suggests**

After a Claude Enterprise smart report analyzes a team's Claude usage, a reader may want to know which repeated workflows could become skills, which rules belong in the code repository, and which examples of complex work stand out across the team. All of these suggestions sit in a single list titled Recommendations. When someone else is the right person to follow up, the finding can be shared with them as an artifact.